**I work in PE, and we normally save the heavy modeling for deals that have progressed. I assumed a tool like Crunched just speeds up that late-stage work. Is that what its customers saw?**

That assumption misses what Anthropic's case study on Crunched reported for private equity. Crunched is an AI Excel analyst for investors and advisors, and with it running on Claude Opus 4.5, private equity teams brought full analytical rigor to early-stage deals. Those deals had previously received deep analysis only at later stages, which is the habit you describe. So the change that the case study highlights is one of timing: thorough analysis moved earlier in the life of a deal. It presents this as one example of Crunched enabling economically useful work that used to be cost-prohibitive.